**Per-message effort: purpose and availability**

Per-message effort lets an application change the effort level of Claude Sonnet 5.6 in the middle of a conversation. It is in beta on supported platforms, so confirm that your platform is among them before designing around it. The levels in question are the model's five effort levels, where `medium` is the default for a request that sets none.